**`num_allowed_hosts` (Claude Compliance API)**

`num_allowed_hosts` is an optional, nullable number in the `anthropic_cloud` config, the summary of an Anthropic-hosted environment included in activities from the Claude Compliance API endpoint `GET /v1/compliance/activities`. It gives the number of hosts on the environment's allowlist. When the environment's networking mode carries no allowlist, the field is unset.

```json
{
  "type": "anthropic_cloud",
  "networking_type": "limited",
  "num_allowed_hosts": 3
}
```